**What string goes in `name` when I override a policy for one tool? I'm unsure about MCP tools in particular.**

It depends on the toolset. In Claude Managed Agents (beta), both the agent toolset and MCP toolsets take a `configs` array, and each entry's `permission_policy` replaces the toolset default for the tool in `name`. For `agent_toolset_20260401`, use one of its available tools, such as `bash`. For an `mcp_toolset`, use the tool name that the MCP server reports.

Suppose your `github` server reports a tool called `merge_branch`. This Python `tools` entry allows the server's other tools and holds that one for approval:

```python
{
    "type": "mcp_toolset",
    "mcp_server_name": "github",
    "default_config": {"permission_policy": {"type": "always_allow"}},
    "configs": [
        {"name": "merge_branch", "permission_policy": {"type": "always_ask"}},
    ],
}
```

Reserve `always_allow` for MCP servers you trust.